**Feeding several messages from TypeScript**

Dmitri is writing a Node.js terminal companion for game writers, who type one idea after another. With a plain string as the prompt, his call ends after the first answer.

The TypeScript Claude Agent SDK handles this with streaming input, which keeps one session open. He writes an async generator that yields `SDKUserMessage` objects and passes it as the `prompt` of `query()`. Between yields, the generator waits for the next message from his user. Here `nextLine()` is his own function that resolves when the writer types something:

```typescript
import { query, type SDKUserMessage } from "@anthropic-ai/claude-agent-sdk";

async function* messages(): AsyncGenerator<SDKUserMessage> {
  while (true) {
    const text = await nextLine();
    yield {
      type: "user",
      message: { role: "user", content: text },
      parent_tool_use_id: null,
    };
  }
}

for await (const message of query({ prompt: messages() })) {
  // handle each message
}
```

Each yielded object is one message sent to the running session.